**Q: Could someone share a short Python snippet that shows the ID and readable name of each Agent Skill Anthropic manages in the Claude API?**

Call the Skills API with `source="anthropic"` and loop over the `data` attribute of the result. This snippet for the Claude Python SDK assumes that your imports and `client` are already set up earlier in the script:

```python
skills = client.skills.list(source="anthropic")

for skill in skills.data:
    print(f"{skill.id}: {skill.display_name}")
```

Each printed line holds the Skill's `id`, a colon, and its `display_name`. Four Anthropic-managed Skills appear: `pptx` for PowerPoint, `xlsx` for Excel, `docx` for Word and `pdf` for PDF documents.